Tobias wrote a script that drafts release notes with the TypeScript Agent SDK and posts the final text. On runs that fail, it posts "undefined", because he reads the same field from the last message no matter how the run ended.

The final result message, `SDKResultMessage`, has two arms with some fields unique to each. Only the success arm has the `result` string, along with the optional `structured_output` and `deferred_tool_use`, which has the shape `{ id, name, input }`. Only the error arm has the `errors` array of strings and the optional `startup_failure_reason`. Checking `subtype` first tells Tobias which fields exist.

```typescript
function report(message: SDKResultMessage) {
  if (message.subtype === "success") {
    if (!message.is_error) console.log(message.result);
  } else {
    console.error(message.errors.join("\n"), message.startup_failure_reason);
  }
}
```

`startup_failure_reason` requires Agent SDK v0.3.274 or later and says why Claude Code refused to start.